A small vendor sells an archiving connector for Claude Enterprise, and its setup form lets each customer enter an audit or legal-hold horizon and an eDiscovery horizon. The developer has to decide what those two values switch on.

The Compliance API's retention limits give two rules.

If the audit or legal-hold horizon exceeds 6 years for activity metadata or local session transcripts (sessions on users' machines), the connector exports Activity Feed pages and local session transcripts to the customer's own archive as it ingests them. Six years is how long Activity Feed records are retained, and it is the default for local transcripts.

If the organization's claude.ai content-retention policy is shorter than the eDiscovery horizon, the connector exports chat and file content before the retention window expires. A late export fails to help, since the Compliance API can't return content that retention has already removed.